**A Go worker with no deletion setting still deletes**

An operator who writes a Go worker for self-hosted Claude Managed Agents (beta) and never mentions deletions gets a worker that removes files from the memory store. The removal is deferred: a locally missing file is deleted remotely only after a subsequent sync finds it still absent. This is the default `"enabled"` mode, shared with Python and TypeScript. Go arrives at it through the zero value of `MemorySyncDeletions` in `environments.EnvironmentWorkerOptions`, so leaving the field out equals this explicit form:

```go
environments.EnvironmentWorkerOptions{
    Workdir:             "/workspace",
    MemorySyncDeletions: environments.MemorySyncDeletionsEnabled,
}
```